**We deployed a fix for dropped thinking blocks and breaks spiked in chats that were already open. How can a fix make it worse?**

The fix was itself an edit. On models with preserved thinking, such as Claude Fable 5.2, the Claude API compares each replayed `thinking` block with the `system` prompt, `tools` and messages that produced it. If your fix changes `system`, `tools` or the opening message, an in-flight conversation no longer matches its own record, however much cleaner the new version is. Apart from some exceptions, running conversations should keep sending the `system`, `tools` and opening message from their last successful request, while new conversations start on the corrected versions.